**Office hours: a Python student asks about waiting**

*My script only needs Claude's answer. Do I have to loop over the tool runner?*

No. The tool runner, a beta feature of the Anthropic Python SDK that runs tools when Claude calls them, can be used in two ways. Iterating shows each intermediate message from Claude. If those messages are of no use to you, call `until_done()` and read the final message. Here `get_weather` and `calculate_sum` are functions already decorated with `@beta_tool`:

```python
client = anthropic.Anthropic()

runner = client.beta.messages.tool_runner(
    model="claude-opus-5-6",
    max_tokens=1024,
    tools=[get_weather, calculate_sum],
    messages=[
        {
            "role": "user",
            "content": "What's the weather like in Lisbon? Also, what's 40 + 2?",
        }
    ],
)
final_message = runner.until_done()
for block in final_message.content:
    if block.type == "text":
        print(block.text)
```

*My weather lookup is slow. Can Claude carry on with something else in the meantime?*

Not with the runner. The Messages API feature that lets Claude keep working while a slow tool runs is called async tools, and the tool runner doesn't support it. Under the runner, Claude waits for the result of each tool.

*What if I switch to the async client and write the tool with `async def` and `@beta_async_tool`?*

That is how tools are defined for the async client, but it is a separate matter. Async functions belong to your Python code, and the async tools feature of the Messages API is unrelated to them. Claude still waits for an `async def` tool to return.

*So how do I get async tools?*

Write the loop yourself and leave the runner out of that part of the application.